**Same user, same date, counted in chat and in Chat and Cowork unified. Bug?**

No, the Claude Enterprise Analytics API allows this. Chat and Cowork unified brings Cowork's features into claude.ai chat, and most of its activity is reported under `chat_cowork_unified`. Some activity from its users, such as voice mode, can still be reported under chat or Cowork. On a day with both kinds, the user can appear in both sets of counts.

Transition days are another cause. A user's activity can be split between products on the day they start using Chat and Cowork unified, and on the day it is turned off for them. How it splits is not guaranteed, so avoid logic that depends on a particular division, and avoid summing the per-product daily counts to get unique users.